The idle limit on Kubernetes is a value that you set for self-hosted Claude Managed Agents, and it bounds how long a session's volume remains. That volume is the session's own `/workspace`, where the agent's files are kept. It stays in place until the session passes the idle limit or until the session ends.